**Q: What name do I pass to `on` to fake `$.store.get` in a mod test? `'$.store.get'`?**

Drop the `$.` prefix and use `'store.get'`. In a Claude Code mod test, `on` registers stubs, which are hooks that answer in Claude Code's place. A stub for a mods API call goes under the call's name without `$.`, so `store.get` answers your mod's `$.store.get`, and `model.complete` answers your mod's `$.model.complete`.

```typescript
on('store.get', () => ({ value: 7 }))
```

With this stub registered, the mod's `$.store.get` resolves to `7`, because the `value` field holds what the call resolves to. If your mod makes a call that no stub answers, a failed test's output shows `no implementation for` followed by the name.